Before pausing an agent that other agents delegate to, consider the reach of the pause on your self-hosted Claude Managed Agents server. It blocks more than the agent's own new sessions, messages and tool confirmations. Any coordinator that names the paused agent as a subagent can't start new sessions either while the pause lasts. Clients attempting it get a `400` error, and the `error.details.error_code` is `agent_paused`.